Kwame manages a small print shop and has just connected his task tracker to Claude in the desktop app. A colleague showed him the tracker's board appearing inside a chat, so he has been searching the settings for a second switch or an extra download that enables it.

He can stop searching. His tracker's connector is an interactive connector, meaning one that displays an app from its service in the conversation. In claude.ai or the Claude desktop app, an interactive connector is added from the Connectors directory, and the app comes with the connector. There is nothing else to turn on for the app itself. To see it, Kwame checks in the message box's **+** menu that the connector's toggle is on and asks for something it can show, such as "Show my open tasks".